`client.messages.create` in the Anthropic Python SDK takes strict tools through its `tools` list. The request below gives `claude-opus-5-6` a `get_weather` tool marked `"strict": True`, which enables strict tool use. Its schema requires `location`, restricts `unit` to two values, and sets `additionalProperties` to `False`. Inputs follow this schema when the stop reason is `tool_use`.

```python
client = anthropic.Anthropic()

response = client.messages.create(
    model="claude-opus-5-6",
    max_tokens=1024,
    messages=[{"role": "user", "content": "What's the weather like in San Francisco?"}],
    tools=[
        {
            "name": "get_weather",
            "description": "Get the current weather in a given location",
            "strict": True,
            "input_schema": {
                "type": "object",
                "properties": {
                    "location": {"type": "string"},
                    "unit": {"type": "string", "enum": ["celsius", "fahrenheit"]},
                },
                "required": ["location"],
                "additionalProperties": False,
            },
        }
    ],
)
```